An organization deciding where AI agents would deliver real business value can start from what other companies have already deployed. Anthropic collected such cases from Augment Code, Grafana, Intercom, Assembled, Thomson Reuters, Legora, Advolve and Inscribe, all of which build on Claude. They span coding, data analysis, customer support and operations, legal work, marketing and financial services. The survey, meant to expose patterns and point to the highest-impact opportunities, is Chapter 02 of Anthropic's guide "Building effective AI agents."